Solve Intelligence makes AI patent software for intellectual property (IP) teams and legal professionals. Its listing in Anthropic's "Powered by Claude" directory, a curated list of businesses that use Claude, says over 400 IP teams across 6 continents use the software for patent application drafting, prosecution, claim charts and invention harvesting. The directory files Solve Intelligence under the Communications category.